A lender's credit associate is reviewing a borrower's spreadsheet. She wants to see what the company owes, what belongs to its owners, and whether those two amounts add up to what it owns.

In Anthropic's anthropics/financial-services repository, the formula reference of the 3-statement-model skill sets out this side of the balance sheet:

```
LIABILITIES
  Accounts Payable (from WC)
  Current Portion of Debt (from Debt)
  Total Current Liabilities
  
  Long-Term Debt (from Debt)
  Total Liabilities

EQUITY
  Common Stock
  Retained Earnings (from RE schedule)
  Total Equity

CHECK: Assets - Liabilities - Equity = 0
```

Current liabilities are Accounts Payable, from the working capital schedule (WC), and the Current Portion of Debt, from the debt schedule. Long-Term Debt also comes from the debt schedule. Equity has two lines: Common Stock, and Retained Earnings from the retained earnings (RE) schedule. Her last question is answered by the check, in which assets minus liabilities minus equity equals 0.